Capture of local sessions, the Compliance API's term for sessions on users' machines, rests on two conditions: the Compliance API is enabled for the organization, and users are signed in with their Claude Enterprise account. Zero data retention (ZDR) adds an exclusion. Local sessions for which ZDR is in effect do not appear in list results, and both the retrieve endpoint and the messages endpoint return 404 for them.